`anthropic-beta: ce-plugins-2026-09-01` is a header that the Update Plugin Marketplace endpoint of the Claude API's Plugins API accepts but does not require. Leaving it out has one consequence: the request must then send the `anthropic-version` header. The endpoint, `POST /v1/organizations/plugin_marketplaces/{marketplace_id}`, is for Claude Enterprise organizations only. A curl call without the beta header can include the version like this:

```bash
-H 'anthropic-version: 2026-10-21'
```